**Checking what a model supports from PHP**

PHP code can learn about a model's web search and code execution support from model capabilities, which have included them since Anthropic PHP SDK 0.55.0 (2026-10-06). The thinking types listed there gained `disabled` in that version and `between_tools` in 0.59.0 (2026-10-15). For a model's lifecycle stage, `/v1/models` received fields and a filter in 0.56.0 (2026-10-07). Model objects have also carried `line` since 0.55.0.